**Q: Does the FDE App plugin come with a connector? If so, what host?**

Yes. The FDE App plugin, listed in the Claude marketplace as a Forward Deployed Engineer for mapping and improving how a company runs, includes one connector. The connector's name is written "Fde App", with only the first letter of each word capitalized, which differs slightly from the plugin's own name, FDE App. It connects to fde.digitaloperationsinstitute.com. On the marketplace listing at claude.com/marketplace/plugins/ai-operations-consultant, this connector appears first under "What's included", ahead of the plugin's six named components (consult, help, map, plan, scope and start). The listing describes the connector only by its name and that host.